**How many organizations one response can hold**

Up to 1000 organizations come back in a single response when a client lists organizations through the Claude API's Compliance API and doesn't ask for a particular size. A client that wants smaller pages can choose any cap from 1 to 1000, but it can't go above 1000. The setting that controls this cap on `GET /v1/compliance/organizations` is the optional `limit` query parameter.

```
GET /v1/compliance/organizations?limit=1
```